**Two outcomes of an unmatched `--transform`**

A `--transform` GJSON path that finds nothing has one of two results in `ant`, the Claude API's CLI, depending on its target. Against a response body, meaning a single-resource command or a list with `--format raw`, the command fails: stderr receives an error and the body, stdout stays empty, and the exit code is 1. Against an item of a list or stream, the item is printed whole and nothing fails.

```bash
ant models retrieve --model-id claude-opus-5-6 --transform nope   # exits 1
ant models list --transform nope --format jsonl                   # full items
```